The numbers in a publishing house's weekly report don't add up. A Rust script asks the Claude API for a listing, counts what comes back, and stops short of the real total. The developer is about to write a loop that tracks his position and requests the remainder piece by piece.

The shortfall comes from pagination, where a long listing is delivered in pages. In Anthropic's Rust SDK (in beta), awaiting a `list()` call returns one page only.

To have the SDK fetch every page, call `.auto_pager()` on the `list()` call in place of `.await`, then loop on `try_next().await?`. The SDK retrieves the later pages, so the hand-written loop is unnecessary. A plain `.await` remains the right choice when a single page is all the script needs.